Before and after a planned identity-provider migration, a garden-center chain wants to compare its Claude Enterprise security controls. The developer's plan is to finish the migration first and then ask for the "before" picture by date.

The Compliance API Security posture endpoint cannot supply that. Every call evaluates every control at call time, and a call stores no result, so earlier results are not kept. The endpoint has no subresources, and any query parameter returns 400.

The baseline has to be captured ahead of the migration and saved by the developer:

```bash
curl --fail-with-body -sS \
  "https://api.anthropic.com/v1/compliance/organizations/91012d09-e48b-438e-a489-1bebfd8fa6f9/security_posture" \
  -H "x-api-key: $ANTHROPIC_COMPLIANCE_ACCESS_KEY" \
  -H "anthropic-version: 2026-10-21" > posture-before.json
```

A second call afterward goes to another file, and `evaluated_at` in each response gives the time of its evaluation. That second call should wait a little, since a change from the last few minutes might not show.